Priya manages laptops for an architecture firm whose security vendor's sensor runs inside the virtual machine that Claude Desktop uses. Each Monday she messages colleagues to ask whether anything looked wrong, because she has no central view of how the sensor's install went.

Claude Desktop's EDR install events give her that view. EDR stands for endpoint detection and response. When an organization runs an EDR sensor in Claude's virtual machine, Claude Desktop reports the result of the install to the organization's OpenTelemetry collector, the service that receives its telemetry. The report is tied to each start of the virtual machine and arrives on the `claude-desktop` stream, so Priya looks for it there in her collector's data. She reads each record as the virtual machine's report about the install, not as proof that a sensor is protecting the device.